Which region wins when a container exports `AWS_REGION` and the AWS profile names a different one? For Bedrock clients in the `anthropic` Python SDK 1.x, the environment does: `AWS_REGION` / `AWS_DEFAULT_REGION` are consulted before the boto3 session / `aws_profile` region, which 1.x now takes into account as the last step. An explicit `aws_region=` argument outranks both. `AsyncAnthropicBedrock` and `AnthropicBedrock` share this lookup order.